A finance operations lead named Tomás has interns summarize each quarterly statement by hand. One intern starts with margins, another with regions, and comparing their notes side by side takes him an afternoon.

He can find a model for consistent notes in the Claude Cookbook recipe "Using Haiku as a sub-agent", a Python example in which Claude Haiku 5.5 acts as a sub-agent, a helper model that extracts information from Apple's fiscal 2023 earnings PDFs before Claude Opus 5.5 answers the overall question. In the recipe's sample output, the Claude Haiku 5.5 extractions are structured Markdown reports that share numbered headings:

1. Document Identification
2. Total Net Sales for the Quarter
3. Net Sales by Category
4. Net Sales by Reportable Segment
5. Key Contributors to Changes in Net Sales
6. Supplementary Context

A shared outline like this lets Tomás look under the same heading in different quarters' reports and compare like with like.